When members of an organization on a Claude Enterprise plan can't see Skills at all, one possible cause is that an Owner has not yet enabled two organization-level settings, or has enabled only one. Skills stay hidden from members until both are active. Searching for "Skills" inside Organization settings and selecting the first result leads the Owner to them. The two switches are code execution and Skills.